**I wrapped my `ids[]` lookup on the Claude Files API in error handling to catch stale file references. It has never fired once. So all my IDs are good?**

That conclusion doesn't follow, because an unknown ID never produces an error on this kind of request. When you pass `ids[]` query parameters to the list endpoint and one of them matches no file in your workspace, the API just omits it from the `data` array and answers normally. Your handler has nothing to catch.

The check has to be a comparison that you write yourself. Collect the IDs in `data` and subtract them from the ones you requested, for example in Python:

```python
missing = set(requested_ids) - set(returned_ids)
```

Whatever ends up in `missing` did not resolve to a file in that workspace.